`VoyageEmbeddings`, imported from `langchain_community.embeddings`, opens the connection to Voyage AI in the Claude Cookbook tutorial "Claude RAG agents with LangChain v1" (March 14, 2024, with `langchain-community==0.0.27`). The Python constructor receives the key through `voyage_api_key` and the embedding model name through `model`, here `voyage-2`. The resulting object, named `embed`, is what the tutorial uses to create embeddings:

```python
from langchain_community.embeddings import VoyageEmbeddings

VOYAGE_API_KEY = "<YOUR_VOYAGE_API_KEY>"
embed = VoyageEmbeddings(voyage_api_key=VOYAGE_API_KEY, model="voyage-2")
```